An identity provider's JWT may list several values in its `aud` claim as an array. A Workload Identity Federation rule on Claude Platform can still check that claim, because a single element identical to the required string is enough to pass, whatever the other elements hold. Each comparison is exact, so a partial match does not count. The required string goes in the `audience` matcher of the rule's `match` block.